**Review comments on a Claude Managed Agents design**

A pull request describes a service on Claude Managed Agents (beta), Anthropic's hosted surface for stateful agents. Its description reads: "On each job, create an agent, then create a session carrying the system prompt and tools. Add the beta header by hand to every SDK call. Run a security check afterward."

**Comment 1: agent creation per job.** Please move this out of the job handler. The required flow is Agent (once) → Session (every run), so the agent is created one time and each job refers to it by ID.

**Comment 2: settings on the session.** The session is the wrong home for these. `system` and `tools` belong on the agent, as does `model`.

**Comment 3: manual header.** Managed Agents does require `managed-agents-2026-04-01`, but the SDK already sets it for every `client.beta.sessions.*`, `client.beta.agents.*`, `client.beta.vaults.*`, and `client.beta.environments.*` call. The handwritten version is redundant there.

**Comment 4: the security check.** Use `/claude-api managed-agents-secure`, from the `claude-api` skill bundled with Claude Code. It has two prerequisites. Claude Code must be current (`claude update` upgrades it), and the `ant` CLI must be set up for the agent's workspace, since that is how the skill reads the agent. After fetching the guide "Secure your Managed Agents deployment", it examines the agent, recent sessions, scheduled deployments, and their environments and vaults. Expect it to scan the current folder for secret-key-like text too, unless told otherwise, naming only the matching files.